**I already pay for a Claude subscription, so I can just hand its token to the Claude Security GitHub Action, right?**

No, the action takes no Claude subscription token. The `anthropic_api_key` input expects a Claude API key. The alternative is workload identity federation, which Anthropic recommends because it keeps no secret in the repository. Federation uses four inputs:

- `anthropic_organization_id`
- `anthropic_federation_rule_id`
- `anthropic_service_account_id`
- `anthropic_workspace_id`

Check for leftover endpoint settings as well. If you have not set `model_base_url`, the input for a model gateway's https URL, then a base URL in the job's environment or in a Claude Code settings file can fail the job.